A missing step in a proof document can be hidden or it can be labelled, and the math-proof plugin's multi-agent skill asks for the label. Its rule reads "a clearly-marked gap is worth more than a papered-over one," and it applies whenever the judge sub-agent writes or rewrites `proof.md`. The wording appears twice in `/math-proof:siege`: once in the DRAFT BRIEF for the first draft and again in the REFINE BRIEF for the revision passes.